A coworking operator's tool already summarizes long subleases chunk by chunk, then glues the results end to end, leaving repeated headings. Meta-summarization finishes with a merging call. Anthropic's Python example for the Claude API, which defaults to `claude-opus-5-6`, uses this prompt, where `chunk_summaries` lists the per-chunk summaries and `details_to_extract_str` holds the details to extract, joined by newlines:

```python
final_summary_prompt = f"""

You are looking at the chunked summaries of multiple documents that are all related.
Combine the following summaries of the document from different truthful sources into a coherent overall summary:

<chunked_summaries>
{"".join(chunk_summaries)}
</chunked_summaries>

Focus on these key aspects:
{details_to_extract_str}

Provide the summary in bullet points nested within the XML header for each section. For example:

<parties involved>
- Sublessor: [Name]
// Add more details as needed
</parties involved>

If any information is not explicitly stated in the document, note it as "Not specified". Do not preamble.
"""
```

The prompt tags the joined summaries, restates the details, requests bullets under XML headers, marks gaps "Not specified" and forbids preamble. The call's system prompt is "You are a legal expert that summarizes notes on one document."